**Q: I run a small shop and keep seeing "Claude for small business" mentioned. What is it, in practical terms?**

Claude for small business is Anthropic's offering for owners who want help running and growing a company. It is built around ready-to-run workflows, which are prepared tasks that Claude carries out and the owner signs off on. On the operations side, Anthropic lists closing the books, forecasting cash, preparing payroll and creating reports. On the growth side, the workflows cover answering leads, drafting proposals, and planning, making and measuring marketing campaigns. Anthropic describes the division of labor plainly: Claude drafts and prepares the work, and the owner makes the calls and signs off.